`agent` in Claude Code's settings takes a string, the name of a built-in or custom agent that the main thread runs as. It may be placed in any settings file (user, project, local or managed) and is unset by default. For a single session, the `--agent` command-line flag takes precedence over whatever the key says.

```json
{
  "agent": "code-reviewer"
}
```